`request_model`, the helper that calls Anthropic's Messages API in the Rust version of the Model Context Protocol (MCP) "Build an MCP client" tutorial, checks the HTTP result before parsing anything. It stores the response status, reads the body as text, and turns any non-success status into an error. The error message contains both the status and the response body.

```rust
let status = response.status();
let body = response
    .text()
    .await
    .context("Unable to read the Anthropic response")?;
if !status.is_success() {
    bail!("Anthropic request failed with {status}: {body}");
}
```